Two brothers run a bike repair shop and have never linked their wage software to Claude. Closing the month, they ask whether what they paid staff will be compared with their books.

It will not, under the month-end-prep skill in Anthropic's Small Business plugin. Step 5a, the payroll cross-check, compares what was actually paid in the month with the ledger's payroll expense lines, and it runs only when a payroll connector is connected. The skill names two, Gusto and QuickBooks Payroll, and treats them as peers, using whichever one is connected.

With neither connected, the skill tells Claude to skip the step and to say that the close packet carries no payroll column. The close packet is the exported workbook and one-page PDF. If the brothers connect Gusto or QuickBooks Payroll, the cross-check becomes part of their close.